# AWS and Google Cloud side by side: how Anthropic cloud links compare

Anthropic lets an organization prove that it administers a cloud account so that its approved programs can apply there. The result is a linked cloud account. AWS and Google Cloud follow a similar pattern, with some differences.

## The unit and its reach

On AWS you link an account, and that link takes in both Amazon Bedrock and Claude Platform on AWS. On Google Cloud you link a project, and Claude Models on Google Cloud is covered whether it is Anthropic managed or Google managed.

## User profile IDs

Each cloud has one platform named for this use. If you send user profile IDs from Amazon Bedrock, link the AWS account. If you send them from Claude Models on Google Cloud (Google managed), link the Google Cloud project.

## Where the link starts

Normally you begin by entering the account's ID in the Verification Portal. Amazon Bedrock has an exception: for Enterprise Frontier Safeguards (EFS) or zero data retention (ZDR) there, the link begins in AWS. For ZDR for your company's own use, ask your account team how to start.

## Adding a platform after linking

Say a project is linked in spring and the team sets up Claude Models on Google Cloud (Anthropic managed) in autumn. A refresh re-verifies the project and links the Claude Platform organization that is new in it to yours. The AWS counterpart is setting up Claude Platform on AWS after the account was linked.

The **Refresh** button is on the portal's **Linked accounts** page, and only AWS accounts and Google Cloud projects linked with the "Link a cloud account" steps have it. Undoing the link that a refresh creates is out of your hands, so check for reasons to wait before clicking.